**Surely only my newest message gets checked? The latest browser result looks fine, yet the request is rejected.**

The check covers more than the last message. For the browser use tool, the Claude API validates the `browser_toolset_20260801` entry in `tools` and every member `tool_use` and `tool_result` block in the conversation (members are the individual tools, such as `navigate` and `screenshot`). If any of them is malformed, the API returns an `invalid_request_error` before Claude runs, so a faulty block from an earlier turn can be the cause.

Look at the `model` value as well. A model that doesn't support `browser_toolset_20260801` produces the same error. Supported models include `claude-opus-5-6`, `claude-sonnet-5-5`, `claude-haiku-5-5` and `claude-opus-4-8`.